A date range, dropdown filter or viewer control in a Google Data Studio report should act on the charts and data sources it was meant for. Designing these elements so that they affect the intended charts and sources is the task of a skill within the Claude marketplace plugin Data Studio Skills - Automations.app. That skill is `data-studio-controls-date-filters`.